`image_path`, `image_path_2` and so on are the fields through which the Claude Code iMessage plugin presents inbound images to the assistant. Every image in an incoming message is surfaced as a local path that the assistant can open with `Read`. This works because the Messages database, `chat.db`, stores attachments as absolute filesystem paths. In the outbound direction, attachments go out as separate messages after the text.